`DELETE /v1/organizations/spend_limits/{spend_limit_id}` clears a per-user override, the individual spend limit pinned to one Claude Enterprise member. After the call, the member falls back to the limit they inherit from a group, a seat tier or the organization-wide default. The Spend Limits API has one exception to watch: when no inherited limit exists, the deletion leaves the member's spend unlimited.